A construction project manager on a Claude Team plan owns a scheduling doc. He gets a notice that an outside surveyor, whom he had allowed to make changes, has brought in a colleague. He had assumed only he could add people.

For Claude artifacts, email invitations (in beta) can be sent by the artifact's owner. On Team and Enterprise plans, anyone who can edit the artifact can also invite people, and that includes people who were themselves invited from outside the organization. The surveyor had Editor access, so the invitation was allowed.

The owner is notified when someone else invites a person or changes an invited person's access. If the manager only wants feedback from a collaborator, he can choose "Commenter" instead of "Editor" under "Their access" in the "Share" menu.